**Ruling out Claude's token when STS returns an unfamiliar code**

Suppose an admin has confirmed that the IAM OIDC identity provider and the trust policy for an AWS role connected through Claude Tag's federated agent access are both right, yet sign-in still fails. At that point Claude's token is not the problem. The meaning of the remaining error comes from AWS's STS documentation, which is the reference whenever the CloudTrail code on the `AssumeRoleWithWebIdentity` event is neither `AccessDenied` nor `InvalidIdentityToken`.